# How to ask Claude about a base64-encoded image in Python

This procedure uses the Anthropic Python SDK and the Messages API with the model `claude-opus-5-6`. Base64 is a text encoding of binary data, which lets the image bytes ride inside the request.

1. Get the image bytes. Here `httpx2.get(image_url).content` downloads them.
2. Encode the bytes with `base64.standard_b64encode` and decode the result to a UTF-8 string.
3. Build an image block whose `source` has `type` set to `base64`, a `media_type`, and the string in `data`.
4. Put the image block and a text question in the same user message. This request places the image first.

```python
import base64
import anthropic
import httpx2

image_url = "https://platform.claude.com/docs/images/vision-example.jpg"
image_data = base64.standard_b64encode(httpx2.get(image_url).content).decode("utf-8")

message = anthropic.Anthropic().messages.create(
    model="claude-opus-5-6",
    max_tokens=1024,
    messages=[
        {
            "role": "user",
            "content": [
                {
                    "type": "image",
                    "source": {
                        "type": "base64",
                        "media_type": "image/jpeg",
                        "data": image_data,
                    },
                },
                {"type": "text", "text": "What is in the above image?"},
            ],
        }
    ],
)
print(message)
```

The sample picture is a JPEG, so `media_type` is `image/jpeg`. The other supported values are `image/png`, `image/gif`, and `image/webp`.

What comes back is an ordinary Messages API message with `role` set to `assistant`, and the description of the picture sits in a content block of type `text`. In Anthropic's published example output for this image and question on `claude-opus-5-6`, the text described a flat-design sunset with mountains, birds and water. Its `stop_reason` was `end_turn`, and `usage` showed 1030 input tokens and 350 output tokens.